Starting from an empty repository, a developer plans a trivia-night backend in which no Claude request will ever be waited on in place. Questions, hints and scoring comments all arrive later and get pushed to players.

Since nothing here is synchronous, the Anthropic Java SDK's asynchronous client fits from the first line. It is typed `AnthropicClientAsync` and built with `AnthropicOkHttpClientAsync`:

```java
AnthropicClientAsync client = AnthropicOkHttpClientAsync.fromEnv();

MessageCreateParams params = MessageCreateParams.builder()
    .maxTokens(1024L)
    .addUserMessage("Write one trivia question about volcanoes")
    .model(Model.CLAUDE_OPUS_5_6)
    .build();

CompletableFuture<Message> message = client.messages().create(params);
```

The default synchronous client would need an `async()` step in each call, as in `client.async().messages()`. This client skips that step. It accepts the same options as the synchronous client, and the difference is in return types: most of its methods, though not all, give back a `CompletableFuture`.